# Quiz with answer key: measuring and controlling latency on the Claude API

Latency here means the time Claude takes to process a prompt and generate an output.

**Questions**

1. An app streams Claude's responses, showing output before it is complete. Which metric is especially relevant to it?
2. Which metric gives a general idea of a model's speed?
3. Where does the effort level go in a Messages API request to Claude Haiku 5.5, and which level is fastest?
4. Claude's release summaries are too long. Is "maximum 100 words" or "one paragraph" the better instruction?
5. Is a tight `max_tokens` value a better match for a multiple-choice grader or for a cover-letter writer?

**Answers**

1. Time to first token (TTFT). It measures from the moment the prompt is sent until the model generates the first token of the response, and it matters particularly when streaming is used to give users a responsive experience.
2. Baseline latency, the time the model takes to process the prompt and generate the response without considering input and output tokens per second.
3. It goes in the `output_config` parameter, written in the Python SDK as `output_config={"effort": "low"}`. Effort is the main speed and cost control on Claude Haiku 5.5, and `low` is both the fastest and the cheapest level.
4. "One paragraph." LLMs count tokens rather than words, so paragraph or sentence limits work better than word counts. Simply asking Claude to be concise, or to reduce its verbosity, is also a valid move.
5. The grader. `max_tokens` is a hard cap that stops overly long outputs, but the API cuts the response off on reaching it, perhaps mid-sentence or mid-word, which might call for post-processing. The technique is usually most appropriate for multiple-choice or short-answer responses that open with the answer.